**Git Bash changes on Windows in Claude Code 2.1.348**

Claude Code 2.1.348 made two Windows changes involving Git Bash. It added a check that refuses an `rm` of the user's home folder when it is typed directly in a Git Bash command. The check does not cover such an `rm` in a script, in `bash -c` or in PowerShell. The release also improved Bash command speed on some slow PCs where Git Bash takes over 10 seconds to start. On those PCs, `ssh` now needs an SSH agent for keys with a passphrase.